**Accent colors in the `brand-guidelines` skill**

`brand-guidelines`, an example skill for Claude in Anthropic's November 19, 2025 article "How to create Skills," defines three Anthropic accent colors. Orange `#d97757` is the primary accent, Blue `#6a9bcc` is the secondary accent, and Green `#788c5d` is the tertiary accent. The skill applies accent colors to non-text shapes and cycles through orange, blue and green, which it describes as maintaining visual interest while staying on-brand.